**How long Claude Desktop on 3P caches the credential helper's output**

For 3600 seconds by default, Claude Desktop on 3P (third-party mode) keeps the output of its credential helper script cached, and it reruns the script once that time is up. An administrator can change the period to any whole number of seconds from 1 upward. A value set through an MDM profile, the local configuration file or the Enterprise Admin Console takes effect without user approval. The setting, available from version 1.2581.0, is "Helper script TTL", and the key is `inferenceCredentialHelperTtlSec`.